A design agency reaches its asset-library MCP server through an MCP tunnel in Claude Enterprise. It runs Docker Compose on a main machine plus one extra machine added later. After setting up a replacement install with a new certificate setup, the administrator assumes the extra machine has switched over too.

It has not. During a certificate option change, added Docker Compose hosts still use the first install's certificate authority (CA). Once the second install passes the setup page's tool call test, each added host has to be moved. Using that host's own name and directory, the administrator removes the host and adds it again from the second install, which is the new first host. The first install is removed after this move, and an Owner revokes its CA if nothing else uses it.